Marta runs a two-person design studio and has just finished a small scheduling app. Before announcing it, she wants to see what similar products came out over the years and what people thought of them, and she would rather not juggle several browser tabs to do it.

Product Hunt, a plugin in the Claude marketplace, covers both halves of her job. Its listing says users can explore over a decade of Product Hunt launches, compare tools using community reviews, and discover startups worth researching. It also says they can create and manage their own launches in Claude, so Marta can study earlier products and announce her app in the same place.

To get it, she visits claude.com/marketplace/plugins/product-hunt and chooses "Add to Claude", which opens in a new tab.